A travel company's staff keep one Slack channel for casual chat and want Claude to stay silent in it. A developer tidying old configuration sees that Claude is already off there and plans to delete the channel's Claude data entirely.

Before doing so with the Claude Tag API (beta, Claude Enterprise organizations only), she should check what the channel would inherit, because a removed channel has no settings of its own. She calls List Slack Workspaces with `include_inherited` set to `true` and finds the channel's workspace. The parameter is `includeInherited` in Java and PHP, and `IncludeInherited` in C# and Go. If the workspace's `enabled` setting (`Enabled` in C# and Go) is `true`, removal would turn Claude back on, so she keeps the channel with Claude turned off. For a channel shared across an Enterprise Grid, this check isn't enough.